Beta and research preview features mark the difference between the two blanket grants that a Claude Enterprise custom role can hold on an `organization` resource. A role covering only stable features, those without either label, shows the action `capability_access_all_ga` in its Admin API permission list. A role covering every product feature shows `capability_access_all`. Neither action extends to model access or to `permission_`-prefixed admin-panel permissions. `inference_hooks_inspection` is also outside both, and a role has it only when a row names that action.